# Questions and Answers: Outcomes of the Hookify Configure Command

The hookify plugin in anthropics/claude-plugins-official includes a configure command for enabling and disabling rules interactively. A rule is a markdown file matching `.claude/hookify.*.local.md`. The command's instructions tell Claude how to respond in several situations.

**What does a successful run report?**
Once the edits are done, Claude is told to display a summary headed "Hookify Rules Updated". It lists rule names under three headings, Enabled, Disabled and Unchanged, and closes with the line "Changes apply immediately - no restart needed".

**What if the project has no rule files?**
The command gives Claude this message to show: "No hookify rules configured yet. Use `/hookify` to create your first rule." The main `/hookify` command is the one that creates rules.

**What if the user is shown the list and picks nothing?**
Claude is instructed to inform the user that no changes were made.

**What if a rule file cannot be read or written?**
Two things are asked of Claude in that case. It should tell the user the specific error that occurred, and it should suggest editing the file manually as a fallback. Manual editing of `.claude/hookify.*.local.md` files is also available when nothing has gone wrong.

**How is a rule removed instead of disabled?**
Deleting the rule's `.local.md` file removes it permanently.

**Where can the full set of rules be seen?**
The `/hookify:list` command shows all configured rules.